**Q: Front-end dev here. There are eight web apps in the commerce-agents examples, which sounds like a lot to install. What do they have in common, and do I run npm in each one?**

A single install covers them. In Anthropic's anthropics/commerce-agents repository, `examples/package.json` defines an npm workspace containing `web-shared` plus every `*/storefront-web` and `*/merchant-web`, and `npm ci` installs all of them:

```bash
(cd examples && npm ci)
```

`web-shared/` is the npm package that all eight apps import. It contains the API client, the session and turn hooks, the event types, the transcript and inspector components, shared primitives and icons, and two app frames, `storefront/` and `portal/`. The event types are in `protocol.ts`, which mirrors the Python file `commerce_common/streaming.py`.